`/litigation-legal:matter-workspace new <slug>`, from the litigation-legal plugin in Anthropic's claude-for-legal repository, produces three files once its intake interview is done. It writes `matters/<slug>/matter.md` from the skill's template, seeds `history.md` with a single "Opened" entry, and creates an empty `notes.md`. The `matter-workspace` skill tells Claude not to auto-switch to the new matter. Claude instead asks:

```
Want to switch to `<slug>` now? (`/litigation-legal:matter-workspace switch <slug>`)
```